**Advice column: letting a CI pipeline call the agent server**

*Our GitHub Actions workflows use the shared server API key to call our self-hosted Claude Managed Agents server. Can they use tokens instead? We may also plug in our own authorization service later.*

Yes. The shared key is merely the default credential, and once single sign-on is configured, services as well as people can authenticate with tokens from an OpenID Connect provider listed under `auth.issuers`.

GitHub Actions needs care, though. It has a single issuer URL for all of its customers, which means a stranger's workflow can request a token for your audience. Nothing except your `roles` entries stops that token. Mappings that suit a private issuer, such as `group: "eng-*"` with `role: developer`, are not safe here.

Choose the claim to match with `groups_claim`, and choose one whose values are exclusive to your callers. The relevant part of the issuer entry looks like this, where the number stands in for your own owner ID:

```yaml
groups_claim: repository_owner_id
roles:
  - group: "1234567"
    role: user
```

The value is quoted and contains no `*` or `?`. No other `roles` entries remain, and `default_role` is absent. Should you later admit Google accounts, the same rules apply with `sub` as the claim, since Google puts no groups in its tokens. Resist matching on `email`: a personal account can carry a company address.

As for your second plan, an authorization service that replaces the built-in roles causes the server to stop reading `roles`. The entry above would then protect nothing, so build the rejection of outsiders into that service before you switch.